**One topic per file, nested as you like**

To give Claude Code project instructions topic by topic, write a separate markdown file for each subject and name it for its content, as with `api-design.md` or `testing.md`. Related files can be grouped in subfolders such as `backend/` and `frontend/`, since discovery is recursive and finds every `.md` file at any depth. All of them belong under the project's `.claude/rules/` directory.